# Code review: daily update job for the Claude Desktop offline package on Ubuntu

A pull request adds a root job, started once a day by a systemd timer, that updates the offline package of Claude Desktop on third-party (3P) from the team's own apt repository. Every update needs administrator rights, so running as root avoids a password prompt. The draft has a defect:

```bash
dpkg --configure -a && apt-get update && \
apt-get install -y --only-upgrade -o DPkg::Lock::Timeout=600 -o APT::Keep-Downloaded-Packages=false claude-desktop && \
apt-get clean
```

**Chaining.** `&&` stops at the first failure, but all four commands must run even if one fails:

```bash
dpkg --configure -a
apt-get update
apt-get install -y --only-upgrade -o DPkg::Lock::Timeout=600 -o APT::Keep-Downloaded-Packages=false claude-desktop
apt-get clean
```

**Monitoring.** The draft alerts on exit codes only. These commands can succeed without updating anything while the repository is down, so track each device's installed version.

**Apt source.** The entry uses `trusted=yes`, which lets `apt` accept the repository with no valid signature. Sign the repository with your own key and name it with `signed-by`. New files should have their signature checked and be renamed with `dpkg-name` (from `dpkg-dev`) before publishing.

**`unattended-upgrades`.** Remove the change that adds this repository to it. One failed download makes it skip Ubuntu's security updates as well.

**Disk.** Add a check for 6 GB of free space. About 2.5 GB of that stays occupied until a restart if the app is open during the update.

**Retention.** The publish step deletes the previous version immediately. An interrupted update normally completes on the next run. If the repository no longer holds the new version, `sudo apt-get install --reinstall claude-desktop` restores the version the device had before, so keep that one until every device has updated.